**Overdue payables total came back negative from QuickBooks. How is that possible?**

Vendor credits cause it. Trap 6 of the QuickBooks report traps file in Anthropic's Small Business plugin explains that `qbo_accounting_get_ap_aging_summary`, the accounts payable (AP) aging summary tool, subtracts a vendor's credits inside the aging buckets and does not show them separately. Those credits include credit memos, overpayments and returns. One vendor with a large credit can drag an entire bucket below zero, and the report's overdue total goes down with it. The file's example is an overdue total of USD -10,976.21.